**The connect button broke after one word was added**

Wanting long-lived access, a developer on a screenplay-feedback tool appended one permission to the list that the connect button has always sent. Now no writer can finish connecting. The list reads:

```text
org:billing_attribution offline_access
```

The tool uses Linked billing, a Claude Platform beta through which customers pay for Claude usage from their own Claude organization. Its pushed authorization request, which asks `auth.claude.com` for scopes, gets `invalid_scope` because the deprecated `org:billing_attribution` has to be sent alone. Pairing it with `offline_access` or with `billing:attribution` is refused. The developer can go back to sending `org:billing_attribution` by itself, or drop it from the request and ask for:

```text
billing:attribution offline_access
```

The second choice needs both permissions turned on in the app's **Permissions** tab and a default workspace. Requests sent in the few minutes after a scope change are also refused, so wait and resend.